# Review: a draft runbook for a new self-hosted Agent Proxy

A colleague submitted this runbook for putting Claude Code runners, which run sessions, behind a self-hosted Agent Proxy.

```
1. From your laptop, test the Anthropic API with the Agent Proxy key.
2. Allow all internal traffic to the proxy's listener.
3. If a runner reports a connection failure, ping the proxy from your laptop.
4. Start a test session. If it finishes, the proxy works.
```

**Step 1: change the machine.** The API and the key need checking from the proxy's machine. If the environment has an `allowed_source_cidrs` address list, it can be limited to the outbound addresses on that list, for instance the proxy's and an orchestrator's. The runbook should also say how to get an address added: ask the organization admin who set the list, or contact the Anthropic account team.

**Step 2: narrow the rule.** A rule that allows internal traffic can open the listener to the whole network. Restrict it to the runners' real source range.

**Step 3: check from the runner.** For a connection failure, verify that the proxy is running, and that the failing runner itself resolves the proxy's host name and reaches its port.

**Step 4: read the proxy's log.** A finished session may never have used the proxy. An empty log for the test session can mean a direct connection, caused by a `claude` that doesn't support the Agent Proxy or by a wrapper that doesn't pass the runner's environment through. The runner's own `claude` counts, and so does any `claude` that a wrapper script or lifecycle hook starts. Add these fixes: update each `claude`, make each wrapper pass the environment through, and apply the runner egress rule.